A null email address or display name in the Anthropic Terraform provider's spend-limit report does not prove that an account was deleted. Both fields are also null for an unavailable account, and the name is null if none was set. Only actual deletion of the underlying account makes `deleted` true. These fields, `email_address`, `name` and `deleted`, appear with `user_id` in `user_actor`. Its sibling `scoped_api_key_actor` holds `scoped_api_key_id`. The pair makes up `items.actor` in the public beta provider's `anthropic_beta_effective_spend_limits` data source.

```hcl
data "anthropic_beta_effective_spend_limits" "report" {}

output "user_actors" {
  value = [for row in data.anthropic_beta_effective_spend_limits.report.items : row.actor.user_actor]
}
```